**Azure-hosted Foundry: can a Fable model use the refusal middleware?**

*Hi all! Our team uses Microsoft Foundry hosted on Azure, and I was hoping to have the Claude SDK automatically try another model after a refusal. We were eyeing Claude Fable 5.1 or Opus 5.6. Are those options?*

Neither one is listed for that hosting option. The feature is client-side fallback, SDK middleware that sends a refused request to the next model in your list. On Microsoft Foundry (hosted on Azure), it's in beta on the Messages API for just five models: Claude Opus 5.5, Opus 5, Sonnet 5.6, Sonnet 5.5, and Haiku 5.5. That list has no Fable or Mythos models. Claude Fable 5.1 and Opus 5.6 are supported on Microsoft Foundry (hosted on Anthropic), also in beta.